**Which parts of the Zoom Scribe API should I monitor for changes?**

Five areas appear as API surface drift watchpoints in the Scribe skill of the partner-built Zoom plugin for Claude, meaning places in Zoom's file/storage transcription service to watch for change. The first is storage providers beyond `S3`. The second is the request field names in `config`. The third is the conventions for webhook signature headers. The fourth is the schemas for response summaries and files. The fifth is support for languages and output formats. The skill presents these as things to watch and does not say that any of them has changed.